**We haven't integrated the Safety Cases API. Can we still answer a Safety Case some other way?**

Yes, write a response file to your Case bucket. In Enterprise Frontier Safeguards (beta), this JSON file tells Anthropic that your team investigated the Safety Case (the set of messages Anthropic asked you to look into) and what you found. It is the route for responding without the API.

The path depends on your storage provider:

- Amazon S3: `review-responses/<case_id>.json`
- Google Cloud Storage: `<organization ID>/review-responses/<case_id>.json`

Use the Safety Case's own `id`, which begins with `rvc_`, for `<case_id>`. The same value must appear in the file's `case_id` field. For case `rvc_01Hq3Zt8KpWv5NcR2yLbXs7D`, the S3 object is `review-responses/rvc_01Hq3Zt8KpWv5NcR2yLbXs7D.json`.